A Swift developer who drives Claude through `LanguageModelSession`, the session type in Apple's Foundation Models framework, will find that some Messages API features cannot be reached. The limit comes from the provider protocol that Apple defines: a capability passes through only if that protocol has a way to describe it. The beta package that connects Claude to the framework, Claude for Foundation Models, follows this boundary and is not a general-purpose Messages API client.